A litigation associate wants an alert the moment a community skill he uses gets an update, but setup has just told him his chat tool isn't connected. The `legal-builder-hub` plugin (anthropics/claude-for-legal) uses Slack for new-skill and update notifications, and its `cold-start-interview` skill tells Claude to explain how to connect anything that shows as not connected.

The skill's example instructions depend on where he works. In Claude Cowork, he goes to Settings → Connectors → Add → Slack and signs in. In Claude Code, he adds the Slack MCP to his config or uses `/mcp`.

Connecting makes notifications real-time, though the plugin also works without Slack. Once he has added the connector, the skill's `--check-integrations` option re-runs the availability check and updates the `## Available integrations` table without touching his role or practice profile.